`claude.googleapis.com` is the host for creating a telemetry destination on Google Cloud (Anthropic managed). The URL names the Google Cloud project through `$ANTHROPIC_GOOGLE_CLOUD_PROJECT`, uses the `global` location, passes through `claudeOrganization/invoke`, and ends with the usual `/v1/organizations/telemetry_destinations` path. A POST to it registers an OpenTelemetry destination, meaning an OTLP/HTTP collector endpoint, for the organization.

```
POST https://claude.googleapis.com/v1/projects/$ANTHROPIC_GOOGLE_CLOUD_PROJECT/locations/global/claudeOrganization/invoke/v1/organizations/telemetry_destinations
```